`errors.As` is the first step in handling a Claude API error in the Go SDK. It unwraps the returned `err` into a variable of type `*anthropic.Error`, and the code then branches on that variable's `StatusCode` field.

```go
var apierr *anthropic.Error
if errors.As(err, &apierr) {
    switch apierr.StatusCode {
    case 429:
        // back off and retry
    }
}
```

This takes the place of the catch chain, ordered from most specific class to base class, that the Python, TypeScript, Ruby, Java, C# and PHP SDKs use.